Claude for Financial Advisors is an Anthropic plugin of ready-to-run workflows for Claude Cowork, and those workflows draw live data from a firm's existing tools through third-party connectors. It is a reference implementation that is not actively maintained and is provided AS IS, without warranty. One of its skills, `portfolio-rebalance-review`, reviews a client or household portfolio end to end. The stages run in a fixed order: performance, drift, analytics, model mapping, rebalance prep and a rebalance rationale memo. A current-against-proposed comparison is added when the advisor asks for one.